To give users a consistent product experience, Anthropic keeps chats and coding sessions inside the commercial products where a conversation with Claude can be saved and picked up again. A saved conversation stays in the product, and the user can delete a chat from the dashboard at any time. The commercial products that retain conversations this way include Anthropic Console, Claude for Enterprise and Claude for Work, among others.